**Q: Creating a Console Admin API key and the form seems too short. Where's the permissions step? Did I skip it?**

You skipped nothing: a Console Admin API key has no scopes to choose. The settings are a name and a key expiration.

1. Sign in to the Claude Console and open the Admin keys page, `platform.claude.com/keys/admin-keys`.
2. Click **Create admin key**.
3. Name the key and select its expiration.
4. Click **Add**, then copy the secret into your secrets manager, since it's shown in full only once.

The key manages the Claude Console organization it was created in. If the Safety Cases API is available to that organization at creation, the key can also read and respond to its Safety Cases, and you can't omit that access.